A stale or unknown reference in the browser use tool (`browser_toolset_20260801`) is an element tag, such as `ref_3`, that your application no longer recognizes. The Claude API can't detect this condition, so your code reports it with an error result. Claude on supported models such as `claude-opus-5-5` then reads the page again. An example result:

```json
{
  "type": "tool_result",
  "tool_use_id": "toolu_01D7FLrfh4GYq7yT1ULFeyMV",
  "toolset_name": "browser",
  "content": "Error: ref_3 is stale or not found on the current page. Re-read the page to get fresh references.",
  "is_error": true
}
```